A publisher's editing tool runs manuscripts through several stages, and the developer wants a timeline that highlights the current stage. Her workaround scans the agent's messages for phrases such as "moving on to".

Claude Managed Agents (beta) emits explicit markers when the session's agent has dynamic workflows turned on. `workflow_run.phase_started` arrives on the session's stream when a workflow run enters one of its phases. It includes `workflow_run_id` and `workflow_run_phase_id`. `workflow_run.phase_ended` arrives when the run leaves a phase, with the same two fields plus `phase_started_id`.

The timeline can highlight a stage on the first event and clear it on the second, using the run and phase IDs to find the row. In Java the fields are `workflowRunId`, `workflowRunPhaseId` and `phaseStartedId`. PHP uses `workflowRunID`, `workflowRunPhaseID` and `phaseStartedID`. C# and Go use `WorkflowRunID`, `WorkflowRunPhaseID` and `PhaseStartedID`.